**Troubleshooting: the API rejects the value in `fallback_credit_token`**

*Applies to:* fallback credit on the Claude API (beta, header `fallback-credit-2026-07-01`), where a retry on another model sends the token from a refusal in order to avoid paying again to cache the conversation.

Two 400 `invalid_request_error` responses concern the value itself, and they have unrelated causes.

**Symptom 1**

```text
fallback_credit_token: Input should be a valid string
```

*Cause:* the request passes the token as an object, but the `fallback-credit-2026-07-01` beta is absent. The object form is accepted only with that beta.

*Fix:* pick one of two changes. Add the beta:

```text
anthropic-beta: fallback-credit-2026-07-01
```

Or keep the request as it is and pass the token as a plain string. Bear in mind that the refused request and the retry should carry the same betas, because a beta on only one of them can fail the match.

**Symptom 2**

```text
fallback_credit_token: invalid or malformed
```

*Cause:* what reached the API isn't what the refusal handed out. Something modified the token or cut off part of it. Check each step in your code that stores, trims or rewrites the value.

*Fix:* send the token character for character as you got it. When the original is gone, retry without a token.

**If the credit still doesn't apply**

Make a test request that sends the token with `mode: "best_effort"`, then read `reason` in the response to see what stood in the way. You are billed for that test like any other request.